**Could a different AWS account point its S3 inventory at our EFS bucket, given that `s3.amazonaws.com` is allowed to write there?**

The grant does not cover that. In a customer-held bucket for Enterprise Frontier Safeguards (EFS), the bucket policy statement `S3DeliversInventoryReports` lets the S3 service call `s3:PutObject` only under `inventory/` and `safeguards-data/inventory/`, and only when three conditions hold:

```yaml
Condition:
  StringEquals:
    aws:SourceAccount:
      Ref: AWS::AccountId
    s3:x-amz-acl: bucket-owner-full-control
  ArnLike:
    aws:SourceArn: {"Fn::Sub": "${RetentionBucket.Arn}"}
```

The source account must be the bucket's account, the source ARN must be the bucket itself, and the ACL value must be `bucket-owner-full-control`. A report about another bucket fails those conditions. On the reading side, Anthropic's maintenance role can fetch the reports with `s3:GetObject` and can list both inventory prefixes.